**Claude Tag billing and limits**

Claude Tag, the Slack beta for Team and Enterprise plans, bills its channel usage to the organization rather than to individual seats, so member caps do not govern it. It has limits of its own at two levels: organization-wide and per channel. Admin alerts come at 75% and 95%. Direct messages and the assistant panel are the exception, since usage there counts against the member's own seat.